Producing high-quality training datasets while preserving data integrity and customer security was what Ricoh USA wanted from a large language model, by the account of one of its executives in August 2023. Ricoh USA chose Claude 2 on Amazon Bedrock, the executive said, for its proficiency in generating such data and for its adherence to stringent standards including HIPAA and SOC II. That account, published by Anthropic, came from Ashok Shenoy, Ricoh USA's Vice President of Portfolio Development.